**Q: Modern MCP logging is supposed to be opt-in, yet the MCP Inspector shows logs when I never picked a level. Why, and can I make one server quiet by default?**

The MCP Inspector opted in for you. On modern connections (the 2026-07-28 MCP revision), clients request logs per request by stamping `_meta["io.modelcontextprotocol/logLevel"]`. The Inspector's per-server default for that level is `debug`, the most verbose one, because the Inspector is a debugging tool.

To opt a server out of logs by default, set `modernLogLevel: "off"` on it:

```json
"modernLogLevel": "off"
```

The setting is per server, so your other servers keep the `debug` default.